Failed sign-ins and sign-outs in Claude Code can be tracked in an OpenTelemetry backend by looking for `success` equal to `"false"` on the event that follows a completed `/login` or `/logout`. That event is `claude_code.auth`. A failure is described by `error_category` and, when an HTTP error was the cause, by a string-valued `status_code`; the raw error text is always left out. The `action` attribute (`"login"` or `"logout"`) says which operation ran, and `auth_method` reports the method used, for example `"oauth"`.